**Does `max_items = 0` on `anthropic_beta_agents` return an empty list?**

It does the opposite. In the Anthropic Terraform provider (public beta), `max_items` is an optional Number argument of the `anthropic_beta_agents` data source that sets the maximum number of items to fetch. When it is 0, all items are fetched, exactly as when the argument is left unset. To cap how many Claude Managed Agents agents come back in `items`, give it a positive number:

```hcl
data "anthropic_beta_agents" "sample" {
  max_items = 10
}
```

This block fetches at most ten agents, while omitting the line or writing `max_items = 0` fetches every one.